# Which Compliance API activity type answers your question?

The activity feed of Claude Platform's Compliance API, `GET /v1/compliance/activities`, filters by type through `activity_types[]`, which cannot be combined with `exclude_activity_types[]`. Several plugin types have similar names, so start from what you want to know.

| You want to know | Filter on |
|---|---|
| When a plugin was created, changed, swapped or removed | `claude_plugin_created`, `claude_plugin_updated`, `claude_plugin_replaced`, `claude_plugin_deleted` |
| When a user switched a plugin on or off for their own account | `claude_plugin_enabled`, `claude_plugin_disabled` |
| When an org admin changed a plugin's installation preference | `plugin_installation_preference_updated` |
| What a security scan concluded about a plugin | `claude_plugin_security_scan_completed` |
| When a workspace began requiring a user profile on inference requests | `platform_workspace_user_profile_attached` |

The second and third rows are the easiest to confuse. Enabling and disabling are personal actions, and their `plugin_id`, `plugin_name` and `marketplace_id` (the marketplace the plugin was installed from) are all optional and nullable. The preference activity is an admin's action, and its `marketplace_id` and `plugin_name` are non-optional strings.

The four lifecycle types in the first row identify the plugin with `plugin_id` and `plugin_name`, and either can be null or missing.

For scan results, read `scan_id` and `verdict`, which is one of `pass`, `warn`, `fail`, `unknown` or `unspecified`. The scanned plugin's `plugin_id`, `plugin_name` and `plugin_version` are optional and nullable.

The last row concerns workspaces rather than plugins. Once a user profile is attached, inference requests served by that workspace must name the profile. The activity gives `workspace_id` and `user_profile_id`, the profile's tagged ID.